With `.proxied`, a production app built on Claude for Foundation Models (a Swift package, in beta for the OS 27 releases) ships without a Claude API key. The app addresses a relay, meaning your own back end at `baseURL`, with standard Messages API requests. The relay adds `Authorization: Bearer <credential>` server-side and forwards each request to `https://api.anthropic.com`. The credential is either a Workload Identity Federation access token or a Developer API key.

```swift
ClaudeLanguageModel(
  name: .sonnet5,
  auth: .proxied(headers: ["X-App-Token": "..."]),
  baseURL: URL(string: "https://api.example.com/claude")!
)
```